If a design depends on outside information, Claude can use web search and connectors while making it. If the relevant material is already in an ongoing chat, a mid-conversation request for a design is built from the files and analysis there, with reference to the user's skills, projects, and memory. These are context features of Claude Design, Anthropic's beta tool for visual work, as reported in July 2026 by Nate Parrott, a product designer at Anthropic.